How are eval scores for a Claude app presented if the report builder has no runtime to execute it? The claude-api skill's builders need `node` or `bun`. Without either one, the user receives the trace file paths and a table showing case, split and per-variant mean of the primary metric, averaged only over status-ok reps. Those are the values a builder would have written to `trajectory/scores.tsv`. Writing an HTML page by hand is not the workaround even here: the fallback is a markdown table computed from `results.jsonl`.